# How to Structure a Claude Cowork Pilot Evaluation

These steps follow the advice in Anthropic's guide "Deploying Claude across your organization" for teams that are about to pilot Claude Cowork, an office agent.

**Run the security review before the pilot.** Claude Cowork reads local files and connects to enterprise systems. Your security team will want to understand the data boundaries, the connector permission model and the auditability options. Claude Cowork's OpenTelemetry support lets admins export usage and tool activity to Datadog, Splunk or whatever backend you run. Finish the review before users are waiting on it.

**Choose two or three champion teams.** One team yields a single data point, while a handful gives you enough to separate the pattern from the team. Favor teams whose lead is motivated and already experimenting with AI. The guide says that such teams surface the real use cases faster than a top-down mandate will.

**Agree on success before you start.** Settle the definition with the relevant stakeholders in advance. The guide gives a contrast: "Hours saved per week" is measurable, and "Transformation" is not.

**Provision plugins at the admin level.** When individuals adopt AI tools without oversight, the result is shadow AI, which means dozens of private workflows that nobody can see, audit or improve. The guide credits admin-provisioned plugins with three benefits:

- They keep things consistent across teams.
- They put security controls in place from the first user.
- They give you a single place to push updates when you improve a workflow.